One container image runs a PHP subtitle-polishing tool for several film festivals, and each festival has its own workspace on Claude Models on Google Cloud (Anthropic managed). The developer has been rebuilding the image per festival just to change that one value.

Rebuilding is unnecessary, because the Anthropic PHP SDK accepts the workspace ID from the environment. The client for this offering is `Anthropic\GoogleCloud\Client`, and the ID can be supplied in code:

```php
$client = new Anthropic\GoogleCloud\Client(workspaceId: $workspaceId);
```

It can also be supplied by setting the environment variable `ANTHROPIC_GOOGLE_CLOUD_WORKSPACE_ID`. With the variable, each festival's container starts from the same image and receives its own value.

The client is in beta. It also requires `google/auth` as a soft dependency, so that package has to be part of the shared image.